**Consultant here. My client keeps all their prompts in their own markdown convention, which I find clunky. Can I deliver the eval inputs in my nicer format?**

Use theirs. When you build an eval for someone's Claude-powered app, the inputs go up for review so that the owner actually reads them, and matching the workflow they already have is what gets that done. An existing viewer for prompts and transcripts, a notebook they like, or a markdown convention they follow is preferable to a new format. The default layout, a table plus one fenced section per case, is for owners who have no such habit. Avoid writing an ad-hoc HTML page as your nicer format, because case text from transcripts, tickets and logs is untrusted.